A museum's digital team keeps a spreadsheet of 40 in-house plugins and wants one sortable column that shows which ones touch more than the conversation. Long free-text notes from reviewers can't be sorted.

The Plugins API, available to Claude Enterprise organizations only, already supplies that column. Each plugin version carries `reach`, a one-word summary of how far the version extends on members' machines and beyond:

- `remote`: it declares an MCP server, a CLI, or something that counts as one.
- `privileged`: it is not `remote`, but it meets a condition such as declaring a hook, or the server could not rule one out.
- `contained`: it is neither of those.

The column needs a fourth state, because `reach` can also be `null`, which means unclassified. An Enterprise Admin API key with `read:plugins` is enough to read versions:

```
GET /v1/organizations/plugins/{plugin_id}/versions/{version}
```